**Worked example: two colleagues finish a quarterly review in Claude Slides**

Priya, whose company is on a Team plan, asked Claude for a quarterly review deck. Claude Slides opened it beside her conversation. Her colleague Tom has to revise the sales slides before she presents on Friday.

Tom can't open the deck yet, because nobody else can until Priya shares it. She opens Share, which lets her choose who gets in and whether they view, comment or edit. Tom has a Claude account, which every invited person needs, and she gives him edit access. She also considers inviting an outside consultant. On Team and Enterprise plans an owner of the organization decides whether sharing outside it is permitted, so that invitation depends on the owner's choice.

With edit access, Tom works in the deck while Priya is still in it. The slide thumbnails show who is on each slide, so she sees him on slide 6 and turns to slide 2.

Slide 2 is crowded. Priya asks Claude to write speaker notes as a script she can read from, which lets her cut the text on the slide. Tom types his own notes under slides 6 and 7. None of these notes show on the slides.

On Friday, Present would play the deck full screen from inside Claude. Since the deck now has notes, Priya picks Present with speaker notes instead. A second window gives her the notes, a clock, the current slide and the next one.